Planning a playable ad and writing the creative code for it are the central steps in how Sett produces these interactive mini-games for mobile game studios. In the architecture that Anthropic's Sett case study describes, a single core model performed both of those steps, and that Claude model was Opus 4.5.